**I'm swapping `docker run` for another launcher in my Managed Agents spawn script. Simplest thing is to forward the whole environment, and the worker needs the environment key anyway, doesn't it?**

It doesn't, so leave the key on the host. In Claude Managed Agents (beta), the worker in the sandbox authenticates with the work item's secret, on worker versions that support this (`ant` CLI 1.32.0 or later). The environment key gives access to every session in the environment, and the agent's commands can read the worker's variables.

Whatever launcher you use, pass only the five variables named here:

```bash
exec docker run --rm \
  -e ANTHROPIC_SESSION_ID -e ANTHROPIC_WORK_ID \
  -e ANTHROPIC_ENVIRONMENT_ID -e ANTHROPIC_BASE_URL \
  -e ANTHROPIC_WORK_SECRET \
  -v "/host/outputs/$ANTHROPIC_SESSION_ID":/workspace \
  your-image
```

The script's full environment includes `ANTHROPIC_ENVIRONMENT_KEY`, which the poller sets.